**Before the next request I tidy up my message history. Okay to shorten the advisor's plaintext advice to save space, or decode the encrypted kind first?**

Leave both alone. When a conversation uses the beta advisor tool in the Messages API, each `advisor_tool_result` block goes back in later requests exactly as you received it, as part of the full assistant content. This holds for `advisor_result` (plaintext in `text`, from an advisor such as `claude-opus-4-8`) and equally for `advisor_redacted_result` (ciphertext in `encrypted_content`, from an advisor such as `claude-opus-5-6`).

You have no decoding step to perform. On the next request the server decrypts the encrypted advice and renders it into the prompt of the executor, the model that continues the task.